**Was this estimate priced from our table?**

A finance-minded team lead sees dollar estimates in the run summaries of a TypeScript Agent SDK agent. His organization has a `modelPricing` table, and he cannot tell whether a given figure came from that table or from list price.

The answer is in `ModelUsage`, the per-model statistics returned in result messages. Its optional `costBasis` field names the price table that priced the model's latest request:

- `list`: list price was used.
- `managed`: a `modelPricing` table was used.
- `unknown`: neither matched the model ID.

```typescript
function flagUnpriced(u: ModelUsage): boolean {
  return u.costBasis === "unknown";
}
```

The field describes only the latest request for that model, and it requires Claude Code v2.1.246 or later. Whatever the basis, `costUSD` in the same record remains a client-side estimate.